The Files API offers a route for data in both directions in self-hosted Claude Managed Agents on Kubernetes and Docker Compose: it attaches files to a session and downloads the session's outputs. It sits alongside the other methods for those platforms. Files also come in through Git repositories attached to the session, and they go out when the agent uploads them or runs:

```bash
git push
```